**Lecture notes: three postures for an MCP toolset**

An `mcp_toolset` is the entry in an agent's `tools` array that governs the tools of one Model Context Protocol (MCP) server in Claude Managed Agents (beta). It has two controls. `default_config` is an object that sets the baseline for the server's tools, and `configs` is an array of per-tool entries.

*Posture one: open.* Leave out both controls. The agent receives every tool the server exposes. The toolset's permission policy defaults to `always_ask`, so a user must approve each call before it runs. Amazon Bedrock has a different default policy.

*Posture two: open with exceptions.* Omit `default_config` and switch off individual tools:

```json
{
  "type": "mcp_toolset",
  "mcp_server_name": "github",
  "configs": [{ "name": "delete_repository", "enabled": false }]
}
```

Everything except `delete_repository` remains enabled.

*Posture three: closed with exceptions.* Disable by default and name what you want:

```json
{
  "type": "mcp_toolset",
  "mcp_server_name": "github",
  "default_config": { "enabled": false },
  "configs": [{ "name": "add_issue_comment", "enabled": true }]
}
```

This suits a server with many tools of which the agent needs a handful. It also keeps any tool that the server's operator adds later turned off until you have reviewed it.

*Rules for entries.* A `configs` entry accepts exactly three keys: `name`, `enabled` and `permission_policy`. The `name` is the bare tool name the server reports. Students who know the built-in agent toolset should note two differences. MCP tool entries have no `type` field, and the web settings offered on `web_search` and `web_fetch` have no bearing on MCP tools.